**Shorter replies seem to make users happier, so can my eval just score brevity?** It's a Claude-powered onboarding helper, and what I truly care about is whether people finish setup.

Brevity is a behavior you assume tracks the goal. An eval used for hill-climbing, the repeated run-change-rerun loop in `/claude-api hillclimb`, should measure the outcome you want to improve, which here is completed setup. One exception exists. If the real outcome is too expensive to measure every round, a behavioral proxy such as brevity is acceptable on two conditions: you say up front that it is a proxy, and you run the winning version once on the real eval at the end.